While porting a ticket-resale site's backend to a thin in-house HTTP wrapper, an engineer lists everything the wrapper must attach to its Claude requests. The site's pricing agent runs its scripts on company servers, and he isn't sure whether that setup needs any opt-in value.

It needs one. Running an agent's tool calls on your own infrastructure is the self-hosted sandboxes feature of Claude Managed Agents, which is in beta on every model and requires this beta header:

```text
managed-agents-2026-04-01
```

Beta headers give access to experimental features and new model capabilities before they become part of the standard API. The engineer adds this exact value as the beta header on the wrapper's Managed Agents requests, such as those that create a session targeting the site's `self_hosted` environment.